A hotel chain's concierge bot attaches a set of tool servers through the MCP connector, the Claude Platform feature for using MCP servers in a request. Different teams chose the server names over time, with no convention. Ahead of a move from Claude Opus 5.5 to Claude Opus 5.6, a developer sorts the names into three groups.

* **Safe:** short names built from ASCII letters, digits, hyphens, and underscores, such as `spa_bookings` or `valet-2`. These need no change.
* **Failing:** a name such as `localhost:8080`. Its colon makes Claude Opus 5.6 return a 400 error.
* **Unknown:** anything else, such as a name with an accented letter or a very long one. These need a test request.

Any server whose name the API rejects should be renamed. Past success proves little, since Claude Opus 5.6 refuses some names that Claude Opus 5.5 accepts.